# Troubleshooting: Cowork cache lifetime counts are zero

**Applies to:** Cowork OpenTelemetry monitoring on Team and Enterprise plans.

**Symptom:** A usage dashboard built on Cowork's `api_request` events shows cache writes in `cache_creation_tokens`, yet `cache_creation_5m_tokens` and `cache_creation_1h_tokens` both read `0`, or are missing.

**Background:** Cowork logs one `api_request` event per API request to Claude. Alongside `model`, the estimated `cost_usd`, `duration_ms` and `speed` (`"fast"` or `"normal"`), the event counts tokens in `input_tokens`, `output_tokens`, `cache_read_tokens` (read from cache) and `cache_creation_tokens` (used to create cache). The two lifetime attributes divide that last count: `cache_creation_5m_tokens` is the portion written with a 5-minute cache lifetime, and `cache_creation_1h_tokens` is the portion written with a 1-hour lifetime.

**If the attributes are missing:** Check the app version. Claude Desktop 3.1623.0 and later send the two lifetime attributes. The `service.version` resource attribute on exported events gives the Claude app version.

**If both attributes are `0`:** Cowork reports zero for both whenever the API response doesn't report the split, and it does so even when `cache_creation_tokens` is above zero. A deployment that routes requests through an LLM gateway should confirm that the gateway returns the `cache_creation` object in the `usage` of each response.

This Python check finds affected events, given each event's attributes as a dictionary:

```python
def split_not_reported(event):
    if "cache_creation_5m_tokens" not in event:
        return False
    return (
        int(event["cache_creation_tokens"]) > 0
        and int(event["cache_creation_5m_tokens"]) == 0
        and int(event["cache_creation_1h_tokens"]) == 0
    )
```

Events that match did write to cache, so count their writes from `cache_creation_tokens` and treat the lifetime as unreported.